`client.Messages.Create` is the Anthropic C# SDK method that sends a message request to the Claude API. Its argument is an instance of `MessageCreateParams`, and its return type is `Task<Message>`, so awaiting the call produces a `Message` object deserialized from the API's response. The method illustrates the SDK's general convention: a client method accepts an instance of its corresponding `Params` class and deserializes the response into a C# class.

```csharp
using Anthropic;
using Anthropic.Models.Messages;

AnthropicClient client = new();

MessageCreateParams parameters = new()
{
    MaxTokens = 1024,
    Messages = [new UserMessageParam { Content = "Name three rivers" }],
    Model = Model.ClaudeOpus5_6,
};

Message message = await client.Messages.Create(parameters);
```